**Decision guide: what to do after drafting a prompt for Claude**

A developer with a freshly drafted Claude prompt typically faces three options. They differ in effort and in how much confidence they give.

| Option | What the developer does | Trade-off |
|---|---|---|
| 1 | Tests the prompt once and decides it is good enough | Significant risk of breaking in production when users provide unexpected inputs |
| 2 | Tests the prompt a few times and tweaks it for a corner case or two | Better than option 1, but users often still do very unexpected things the developer has not considered |
| 3 | Runs the prompt through an evaluation pipeline to score it, then iterates on objective data | More work and cost upfront, and much more confidence in the prompt's reliability |

An evaluation pipeline here means automated testing that scores a prompt.

**When is one test tempting?** It feels sufficient when the first output looks right. A single run says little about inputs that the developer did not try, and unexpected inputs are what break a prompt in production.

**Do a few manual tweaks solve the problem?** They improve on a single test, because a corner case or two gets handled. The cases that nobody thought of stay uncovered.

**When does the pipeline justify its cost?** The investment of time and resources pays off when the application needs reliable, production-ready prompts that work consistently across diverse user inputs. A Claude application with that requirement points to option 3.